**After full eval runs in a Claude latency sweep, two setups are too close in seconds to separate. Which advance to the next stage?**

If they are tied with one of the leaders, both do. Every configuration (a model, effort and thinking combination) that survives the quick first pass on a task subset gets the full eval. From those results, carry forward:

- the best configuration within your cost limit per task;
- the best at no more than today's cost, where that is a different one;
- every configuration tied with either of those.

"Tied" means that the test you chose in advance for a difference in seconds can't separate them. The configurations carried forward are the ones on which you later try combinations of other changes.